Being a Claude Enterprise organization is a precondition for adding a User to an RBAC Group through the Claude API. Before writing a script against `POST /v1/organizations/rbac_groups/{rbac_group_id}/members`, a developer should confirm that the organization is of that kind. The limit comes from the RBAC Groups API as a whole, which is offered only to Claude Enterprise organizations and which includes the Add RBAC Group Member endpoint.